On his second week at a logistics firm, a dispatcher learns what one of the company's abbreviations stands for and does not want to explain it to Claude again tomorrow. With Anthropic's productivity plugin installed, he can say "remember this" or phrase it as "X means Y". The plugin's memory-management skill treats acronyms, terms and shorthand as glossary items and tells Claude to add them to `memory/glossary.md`, the file that holds the complete list of workplace terms and can grow indefinitely. A second step depends on how often the term comes up. If it is frequently used, Claude is also to add it to the Quick Glossary in `CLAUDE.md`, the small working-memory file that Claude checks first. An abbreviation that he rarely uses stays in the glossary alone, which keeps `CLAUDE.md` short.